**Memory versions are scoped to the store**

Memory versions (`memver_...`) are the immutable snapshots that Claude Managed Agents writes for each mutation to a memory. Their owner is the memory store, a beta feature for cross-session agent memory, and not the individual memory they describe. Deleting a memory therefore does not delete its versions, and the audit trail extends to deleted memories. Retention still applies: a version is kept for 30 days after it's written, and the exception that preserves recent versions regardless of age covers live memories.